An organization owner can end a Claude Code agent proxy provisioning link before or after a teammate has used it, and the Compliance API's GET `/v1/compliance/activities` feed tells the cases apart. If the link is unfilled and the owner revokes it, the type is `ccr_agent_proxy_provisioning_link_revoked`. If a credential was already submitted and the owner turns it down, the credential and its disabled rule are deleted and the link is revoked as well. That outcome, with the owner as actor and the submitter kept for attribution, is `ccr_agent_proxy_provisioning_credential_rejected`.